The details you gave for a customer may go out of date, or Anthropic may restrict or ban the profile tied to one of your customers. Each situation involves a Claude API user profile that was created earlier for an end customer, someone who uses Claude through your product or platform, and neither is part of initial setup. Both fall under managing user profiles.